**Is Candid in Claude only a directory of organizations?**

*I'm brand new to fundraising and honestly don't know what to search for yet. Can the Candid connector help me learn the basics, or does it just list charities?*

It does more than list them. The Candid connector includes knowledge search, which opens Candid's expert knowledge base to Claude: research reports, training materials, blog posts, and curated daily news.

For a beginner, try "I'm new to grant writing. What are best practices?" Claude then searches Candid's learning and help sources for expert guidance, training materials, and relevant articles. A sector question such as "What are the latest trends in climate philanthropy?" also works, and Claude looks for recent articles and research and synthesizes the findings. The connector is in beta on paid Claude plans.